**Q: Do I have to remove my Claude widget and add it again to swap it or make it bigger? Also, I use large text on my iPhone, so will it adapt?**

You don't need to remove anything. For a custom widget made with Claude for iOS (beta on Pro, Max, and Ultra), touch and hold it on the Home Screen. Tap "Edit Widget" to choose a different one of your widgets, or tap a size to resize it. Text adapts too: when your device's text size is set above the default, the widget's text grows wherever it has room. At accessibility text sizes, a large widget shows larger text and less content.